Egress is a process's outbound network access, and a local Model Context Protocol (MCP) server normally has it without restriction. Servers with no network need, such as those that work purely on local files or tools, should run with egress disabled. With containers this takes one flag:

```
--network=none
```

Servers that do need the network should have a known list of destinations, and traffic to anywhere else is worth investigating.